**Following one note through a rename and a deletion**

Hannah maintains a writing-assistant agent for a magazine. Its style note once lived at `/preferences/formatting.md`, was renamed, and has now been removed. She tried matching history entries by file path, but the trail broke at the rename.

A path isn't the right key here. On Amazon Bedrock, the beta List Memory Versions endpoint for Managed Agents memory stores has a `memory_id` query parameter that returns only versions of the memory with that `mem_...` ID. The filter follows renames, and it still works after the memory is deleted. Every version (a record of one change) carries a `memory_id` field, so Hannah copies the ID from an entry she already found:

```
GET /anthropic/v1/memory_stores/{memory_store_id}/memory_versions?memory_id=mem_011CZkZ9X2dpNyB6YbtxvB6e
```